**Q: Odd one. My MCP App usually pops into Claude's side panel by itself, but when I had an artifact open there, it rendered inline in the chat. Is that a bug?**

That's expected behavior. Setting `preferredDisplayMode` to `fullscreen` in `_meta.ui` of the view's `ui://` resource asks Claude, on the web or in Claude Desktop, to open your view in the panel next to the conversation without a click. When that panel is already occupied by something else, your view stays in the conversation. An artifact is one such occupant. A file or a view from another connector has the same effect. So before you debug your server, check what the side panel was showing when Claude called your tool.